The next thing a customer sees after approving Linked billing is the developer's own app, with no confirmation screen from the approval page on `auth.claude.com`. Product teams planning the return experience should account for that direct handoff. It happens when the person clicks **Link and authorize**, the button on the final approval screen. Linked billing lets the customer's Claude organization pay for the app's usage and is in beta on the Claude API.